**No grants to be found in organization settings**

A user in a Claude organization may look for grant settings and find nothing. Three conditions explain this: the plan isn't Claude Enterprise, which is the only plan with these pages; Anthropic hasn't yet issued a grant (an approved program) to the organization; or the person's role isn't able to view it. An Owner of the organization or the Anthropic account team is the contact for help. The affected locations are the Grants page and the Grants section inside a role's Models tab.